# True or false: six beliefs about IP allowlist writes

These statements concern the Claude Admin API's IP allowlist endpoints, in beta under `anthropic-beta: admin-ip-allowlist-2026-10-22`.

**"A timeout means nothing was saved."** False. A refused request saves nothing, but after a timeout, a 503 or an automatic retry, an earlier attempt may have been stored. A 503 can mean that the save couldn't be confirmed. Wait a few seconds and read the list before retrying.

**"Repeating a saved write is harmless."** True, provided nothing else changed the list. It still counts toward the organization's 60 writes per minute. Reads allow 300 per minute, both limits are separate from other Admin API endpoints, and a 429 gives the wait in `retry-after`.

**"Turning the allowlist on changes `ip_ranges_version`."** False. The version derives from the ranges alone, so identical lists match in either state.

**"All 409s need the same fix."** False. `ip_allowlist_version_mismatch` requires a fresh read, the change reapplied, and a new send. `ip_allowlist_busy` reports another change in progress on the organization, so resend after a few seconds.

**"The list stores entries exactly as typed."** False. Sending `203.0.113.5` yields `203.0.113.5/32`, `203.0.113.5/24` yields `203.0.113.0/24`, and `2001:DB8:0:0::/48` yields `2001:db8::/48`. A comparison with a local copy has to allow for this. Two entries for one network return 400 `ip_allowlist_duplicate_range`; keep one entry for the network in `ip_range`.

**"If the API answers from my new range, traffic can move."** False. These endpoints follow changes within seconds, so success there is no proof. Keep the old range, wait about 15 minutes, confirm that the apps and traffic work from the new one, move the traffic, and then remove the old range from an address that stays on the list.